Elena administers Claude Enterprise for a publishing house and likes to keep things lean, so she plans to keep conversations for a brief time at first and extend it if editors complain. Half of her assumption is right. The data retention period in Claude Enterprise can be changed whenever the admin likes. The other half fails: conversations already deleted under a shorter window are gone for good, and lengthening the period afterward does not bring them back. That is why data retention is counted among the four rollout settings that are hard to undo. It belongs to the Visibility decision, which covers how long data is kept. Elena should ask editors how far back they need their conversations before she picks a short window.